An operations manager at a furniture wholesaler spends every Monday turning raw numbers into a spreadsheet, a slide deck and a printable report. She asks the developer on her team whether there is a worked guide for getting Claude to produce these files through code.

The developer points her to the Claude Skills Cookbook, which lives in the `skills/` folder of Anthropic's GitHub repository anthropics/claude-cookbooks. It is a guide to using Claude's Skills feature for document generation, data analysis and business automation. Skills are packages of instructions, executable code and resources that give Claude specialized capabilities. The cookbook covers two things she needs: using Claude's built-in skills to create Excel, PowerPoint and PDF files, and building custom skills for specialized workflows, which would matter later if her reports need the company's own conventions.